A wealth adviser named Grace has several tables of revenue and margin figures sitting in her Claude conversation, pulled in from her data integrations. The numbers are all there, yet she cannot tell a client what they mean.

Her next step is the Analyze phase, the middle stage of the Retrieve, Analyze, Create workflow for financial analysis in Claude. During this phase Claude processes and interprets the retrieved data to identify trends, calculate metrics and generate insights. It uses calculations, comparisons and pattern recognition to turn raw data into actionable intelligence.

Grace gets there by asking Claude specific analytical questions about the data already retrieved, such as how margins compare with the prior year or how one company's revenue growth stands against its competitors. Those findings then feed the final deliverable she requests in the Create phase.